# Briefing: Reviewing a Bar Chart of Gains and Losses

This briefing applies the graphing skill from the claude-tag-data-viz plugin to one common case: a matplotlib bar chart in which some categories went up and others went down. The skill has Claude read the rendered PNG back before handing it over, and four of its guidelines are worth checking during that review.

**The axis range.** matplotlib handles negative values, but the skill still asks for a check that the y limits include them. Since the bars in this chart go both ways, a zero line should be added.

**The category labels.** Rotation is reserved for x labels that would otherwise collide. Short names stay horizontal. If the names are long, the skill notes that they read better on a horizontal bar chart, so changing the chart's orientation is the option to consider.

**The values.** With roughly a dozen bars or fewer, each bar should be labeled with its value. The skill's reasoning is that "Axes and gridlines are for reading trends, not exact values." A chart of eight categories falls inside that range and gets value labels, while one with forty categories is well outside it.

**The annotations.** The chart should mark what matters. The skill's examples are a deploy line, a threshold, the peak and the anomaly the user asked about. If the user wanted to know about one category's unusual drop, that bar earns a note. Marks the reader did not need count as clutter and should come off.

Any problem found in the review is fixed and the chart is rendered again until it is right.